Invoices for a Claude Team plan bought directly on the web arrive by email with no request needed: every charge triggers an automatic message to the organization's billing email address(es). If a different address should receive them, or additional people should be included, Anthropic's Support team is the one to contact. An older invoice can be located in the billing inbox by searching for the subject line "Your receipt from Anthropic."